Sam, a freelance video editor, clicks the URL that a client's admin sent for joining the client's Claude Team organization. He logs in with his own business email address and gets an error, while the client's staff joined through the same URL without trouble.

The URL is an invite link, and joins made through it respect the organization's allowed domains list. After a person signs up or logs in, Claude checks their email domain against that list. Only users whose email address is on an allowed domain can join, and anyone else sees an error. Sam's domain isn't on the client's list, which explains the different result. The rule applies on Team and Enterprise plans wherever invite links are available. If he believes the error is a mistake, the next step is to contact the organization's admin.